**Briefing: estimating the token cost of an AI-driven modernization**

Anthropic's forward deployed engineers write that they are often asked what a code modernization will cost in tokens. Their answer, in the September 23, 2026 article "How to prepare for AI-driven code modernization projects," is that every effort differs. They offer a list of drivers and a method of measurement.

**Main cost drivers.** Two of the four depend on the certificate, the set of conditions a change must meet to be considered correct.

- The amount of the codebase that has to be read, compared with the amount changed.
- How involved the certificate is. In a regulated environment, verification usually takes the larger share, not writing the change.
- The volume of new test writing and test repair the certificate demands.
- The reconciliation work that comes from other teams merging while the run is in progress.

**Method.** Teams measure token usage during the pilot, when the modernization is completed on a small part of the codebase, and extrapolate to the rest of the run. Whatever the pilot couldn't see is treated as an unknown, and reconciliation on a live codebase is the example given. The resulting figure is an estimate of the cost floor for the full modernization.

**Using the measurements again.** Pilot data also shows where to optimize the agentic workflow. The engineers advise finding the parts that consumed the most tokens and considering how to make them more efficient. Compute-heavy verification signals should sit behind cheaper gates, so that they run only once easier checks have passed. According to the article, Claude can do much of this analysis with the team if it has access to both the workflow and the pilot data.